**Why hook up Datadog for a billing report?**

A bill shows that spend rose, while Datadog helps show what was happening at the time. In the Claude Cowork cloud cost anomaly workflow, the Datadog connector lets Claude line up a cost spike with the traffic, the deploy, or the job that ran during that same window. This supports the part of the report that traces each flagged cost line back to the workload or change behind it. Add Datadog as a connector during setup; as with the other tools in the workflow, permissions and access are yours to control.